**We're migrating several Claude browsing agents from Claude Platform on AWS to Microsoft Foundry, hosted on Azure. Which ones will need a different model?**

Plan a model change for any agent on Claude Fable 5.2, Claude Fable 5.1, Claude Fable 5, or Claude Opus 5.6. Claude Platform on AWS lists those four for the browser use tool, and Microsoft Foundry (hosted on Azure) does not.

The remaining seven carry over through the Messages API: Claude Opus 5.5, Claude Opus 5, Claude Opus 4.8, Claude Sonnet 5.6, Claude Sonnet 5.5, Claude Sonnet 5, and Claude Haiku 5.5. An agent on Claude Opus 5.6 can therefore stay in the Opus family, while an agent on a Fable model has to switch families.